**We export OpenTelemetry data from Claude Code, and my understanding is that any OpenTelemetry use rules out Code Mode. Still the case?**

Not entirely, since Claude Code 2.1.329. Code Mode, in which scripts make tool calls, can be turned on while OpenTelemetry events and metrics are enabled, and every tool call that the code makes sends its events. Tracing is the exception: it still keeps Code Mode off.

That release also loosened the conditions in the other direction. Code Mode was changed to start even when telemetry, nonessential traffic or feature flags are turned off. An administrator who does not want Code Mode running can keep it off in managed settings.